**Q: Weird one: my reminder seems to vanish in the middle of a tool loop, though nobody has typed anything. Bug?**

That's expected if you sent it as a turn-scoped system message with `"clear_at": "next_user_message"` (Claude API beta `mid-conversation-system-clear-at-2026-08-21`). A user message that holds only `tool_result` blocks counts as the next user message. When Claude calls another tool and your code returns the result, that message clears the reminder, with no human involved.

If the reminder applies to the next step too, append a new one after the new `tool_result` message and keep the earlier copy untouched, since models with preserved thinking (Claude Fable 5.2, for example) check `thinking` blocks against prior messages. On Sonnet 5.5, avoid sending a reminder after every tool result.